**A one-list update that overlaps read-only repositories (Claude Tag API)**

Suppose a script adds an entry to a Bundle's write list through the beta Claude Tag API, open only to Claude Enterprise organizations, and leaves out the read-only list. If that entry covers something the Bundle currently grants as read-only, the request is refused with status `400`:

```text
repositories: an entry would raise read-only access that the bundle grants; send `read_only_repositories` too; `details.repositories` lists each one
```

Sending `repositories` and `read_only_repositories` together grants the write access, while dropping the entries in `error.details.repositories` preserves read-only access. This refusal's code is `repository_read_only`.